Impact metrics belong to the Platinum level, which marks the most comprehensive information about an organization. Detailed financials and demographics correspond to Gold, program information and organizational details to Silver, and basic core organization information to Bronze. These four levels are Candid's seals of transparency. A user on a paid Claude plan can have Claude narrow a nonprofit or foundation search by seal with the Candid connector, which is currently in beta.